**`external_key_in_workspace_policy`**

`external_key_in_workspace_policy` is an error code of the Claude API's External Keys endpoints, returned with HTTP status 400. It means that the External Key can't be deleted or reconfigured while the organization's Workspace Policy lists it as an allowed key. The restriction covers both actions, deletion and reconfiguration, and it holds for as long as the key is on that list.

```
error_code: "external_key_in_workspace_policy"
```